A week of evaluation runs for a plant-care advice app produced sensible answers, normal logs and no errors. The developer wonders whether anything in that output would have warned her if a different model had quietly answered some of the requests.

Possibly nothing would have. Silent substitution may surface nowhere except the `model` field of the Claude API response, which is why a harness should check that field on every call. The stakes are high, because a score served by the wrong model measures nothing about the model she meant to test.

A second, independent check is available where the provider exposes usage or billing records. She should compare the evaluation's aggregate against those records once. If the provider exposes no such records, the per-call assertion on the response's `model` remains her safeguard.